System-message tool updates, a beta feature, add or remove tools in a running Claude Opus 5.6 conversation. The change goes into a system message, and the request must include the beta header for the platform in use. Since the original `tools` field stays as it was, the conversation remains append-only and satisfies the prefix check, which compares `system`, `tools`, and earlier messages whenever a thinking block is sent back. Prompt cache hits are retained with this pattern as well.